**A chat app with a model dropdown, and other poor matches for outside planning**

In a product that simply forwards each message to whichever Claude model the user selected, the user has already settled the balance of cost and quality. A bot that answers one question and stops leaves no plan to improve. An application whose every turn truly needs the stronger model's full ability has no mechanical turns to hand to a cheaper one. All three gain less from the advisor tool, the beta feature that lets an executor model consult an advisor model.